A Security posture attestation activity may arrive from the Compliance API Activity Feed after the rest of its burst was already stored. So that it still counts toward a rule for many changes by one person, include all stored activities in the count, and raise the alert only when the group contains something stored since the last run. The sliding window should reflect how fast the person acted and not how fast you ingested, which is why it uses `created_at`.